**Valid range for the thinking budget on pre-4.6 models**

*A legacy service of ours runs on a Claude model from before Opus 4.6 and Sonnet 4.6. I tried a budget of 500 tokens with `max_tokens` at 16000. Is 500 allowed, and what's the ceiling?*

500 is too small. On Claude models older than Opus 4.6 and Sonnet 4.6, extended thinking is switched on with `"type": "enabled"` plus `budget_tokens`, and the budget has two bounds: at least 1024, and strictly less than `max_tokens`. With `max_tokens` at 16000, a budget of 16000 is out of range as well. This Messages API fragment fits:

```json
"max_tokens": 16000,
"thinking": {"type": "enabled", "budget_tokens": 2048}
```

Claude Opus 4.6 and later and Claude Sonnet 4.6 and later should use adaptive thinking, `{"type": "adaptive"}`.